**Q: Classic Zoom scope for ZVA transcripts?**

Use `zva_report:read:admin`. It is one of Zoom's classic OAuth scopes in the Report category, and its description reads "View zva engagements". According to the classic scopes reference in the Zoom plugin's `oauth` skill (anthropics/knowledge-work-plugins), five APIs are associated with it:

- Get ZVA transcripts
- Get ZVA variable details
- Get ZVA query details
- Get ZVA Surveys
- Get ZVA engagements

All five are Get operations. The description mentions only engagements, but transcripts, variable details, query details and surveys are listed under the same scope. None of the five is listed under `report:read:admin`.